The session transcript endpoints of the Claude Platform Compliance API are these two, for sessions on users' machines and in the cloud respectively:

```text
GET /v1/compliance/apps/sessions/local/{session_id}/messages
GET /v1/compliance/apps/sessions/remote/{session_id}/messages
```

Both validate two truncation parameters, `tool_use_input_max_bytes` and `tool_result_max_bytes`. Each parameter accepts a positive byte count, or `-1`, which stands for the server maximum. A value such as `0` is rejected with a 400 `invalid_request_error`.